# Memo: limits of tag data for the spend dashboard

**To:** Analytics team
**Re:** Reading cost codes from the Compliance API

Our dashboard will group local Claude Code and Cowork sessions (those running on users' machines) by tag. A tag is a user-set label, and a cost code looks like `{"cost_code": "CC-4410"}` in the `tags` object. Tagging is open to eligible Claude Enterprise organizations and applies to sessions outside claude.ai projects. All three local session endpoints (list, retrieve, and messages) return the object, formatted like a chat's `tags`. Four properties affect the build.

1. **Values lag edits.** `tags` contains whatever was sent with the session's latest retained Claude API call. A user who changes a cost code will see the old one in our data until that session makes its next call.

2. **No event announces a change.** The Activity Feed doesn't record tag changes on local sessions. The sync job has to poll the list at `/v1/compliance/apps/sessions/local` with `updated_at.gte` windows that overlap from one run to the next, deduplicating sessions on `id`.

3. **Empty is ambiguous.** Please name the `{}` bucket "no tags returned" rather than "untagged by user". Besides a latest call that carried no tags, causes include a latest call made in a claude.ai project, an organization that isn't eligible, and an organization using a customer-managed encryption key.

4. **Read failures are all-or-nothing.** If the API can't read the tags of a single session, the entire request comes back as a 503. The job should retry it with backoff and should not treat that response as an empty page.

The job authenticates with a Compliance Access Key holding the `read:compliance_user_data` scope.